**`addTools()` and `removeTools()` and the prompt cache (Anthropic TypeScript SDK)**

`BetaToolRunner.addTools()` and `BetaToolRunner.removeTools()` change the tool set of a running conversation by sending the change as a message. They depend on the `inline-tools-2026-09-15` beta. The `tools` parameter itself is left alone: every request carries it exactly as you first passed it. This matters because editing `tools` in the middle of a conversation misses the prompt cache for everything sent so far. `BetaToolRunner` is the beta helper returned by `anthropic.beta.messages.toolRunner()`.